**Who holds the encryption key for a message thread?**

*Beginner question, sorry. I heard Claude threads are encrypted. Am I supposed to generate a key and pass it in somewhere?*

The server manages the key. When you use a message thread, the beta Messages API feature that keeps a conversation on the server between turns, its conversation, system prompt and tools are held in memory and encrypted under a server-managed key. What you add to a request is the `thread` parameter and the beta header value `message-threads-2026-08-12`.

The encrypted contents are never written to durable storage and are deleted no more than 1 hour after the thread's last use. Encryption doesn't change eligibility: requests to `/v1/messages` with `thread` are "Not eligible" for zero data retention and for HIPAA.